**Predict the outcome: five situations in Claude Managed Agents**

Decide what happens in each case before reading the answer.

**1. An agent stores a custom tool (one your application executes) named `ant__lookup`, and you create a session that would use it.**
The session is refused with a 400. The agent also accepts no update except one that sends `tools` without `ant__lookup`.

**2. A session is `idle`. You call `sessions.update()` with a shorter `agent.tools`, then inspect the agent object.**
The session uses the new list and the agent object shows the old one. Replacing `agent.tools` or `agent.mcp_servers` this way is an override for that session alone, available while it is `idle`.

**3. You declare an MCP (Model Context Protocol) server like this:**

```json
{ "type": "url", "url": "https://mcp.linear.app/mcp" }
```

The declaration is incomplete. All of `type` (`"url"`), `name` and `url` (the Streamable HTTP endpoint) are required, and the unique name is what the toolset entry points to. The complete pair is:

```json
{
  "mcp_servers": [
    { "type": "url", "name": "linear", "url": "https://mcp.linear.app/mcp" }
  ],
  "tools": [
    { "type": "mcp_toolset", "mcp_server_name": "linear" }
  ]
}
```

**4. You want `allowed_domains` on an item in that toolset's `configs`.**
It isn't available. Web settings apply to `web_search` and `web_fetch` in the agent toolset. An MCP `configs` item takes `name`, `enabled` and `permission_policy` and nothing more, not even `type`.

**5. The SDK session tool runner (Python, TypeScript or Go) receives three async custom tool calls together, with default settings.**
They execute one after another. If the tools can overlap, raise `max_concurrent_calls`. The same advice holds when subagents produce the calls.